Finding PDF files in Slack that match the word budget, with a date filter set after 1 January 2025, takes one line:

```
content_types="files" type:pdfs budget after:2025-01-01
```

Swapping the type filter changes the kind of file: `type:images` for image files, `type:documents` for document files, `type:spreadsheets` for spreadsheet files and `type:canvases` for Slack Canvases. The part that directs the search at files is the `content_types="files"` parameter, as set out in the slack-search skill of the Slack plugin in anthropics/knowledge-work-plugins.